A ramp limit is the Claude API's cap on how quickly an organization's token usage of a model can grow. It explains why a sharp increase in usage can lead to 429 errors even while traffic is under the input and output tokens per minute limits. Every model has a ramp limit of its own, so heavy traffic should be moved from one model to another gradually.